# Worked example: labeling two projects whose totals shifted

An analyst reruns a September 2026 report from the Usage and Cost Analytics API, grouped by project. Reports by project and project tag are in beta and use the header `analytics-usage-cost-2026-08-24`. One project's cost has dropped, another's has risen by the same amount, and neither has a name in her spreadsheet.

She checks the organization's total first and finds it unchanged. That pattern fits usage moving between projects, which can happen to some usage from before December 15, 2026 (UTC) and never alters the total. Had the total differed, the cause would be a later update to usage and cost under the API's data freshness rules.

To name the projects, she picks the lookup by ID prefix with a small Python helper:

```python
def name_lookup(project_id: str) -> str:
    if project_id.startswith("chan_"):
        return "Get Project Usage"
    if project_id.startswith("claude_proj_"):
        return "Get Chat Project Usage"
    raise ValueError(project_id)
```

The `claude_proj_` project is missing from her Get Chat Project Usage results for September. That call skips projects with no chat activity from `starting_date` to `ending_date`. She moves `starting_date` back to January 1, 2026, the earliest start allowed, and the name appears because the project had chats in the spring. Widening helps only when chat activity exists outside the original range.

The `chan_` project comes back from Get Project Usage with `project_name` equal to `None`, the Python form of `null`. The project is private, deleted, or unnamed. Matching such an ID to a name might not be possible, so she labels the row with its ID.